**I called `/v1/user_profiles/eligibility_lists` and got no versions back. I assumed a bad list name would be rejected. What's going on?**

Check your `policy` value first. On the Claude API's beta List Eligibility Lists endpoint (`GET /v1/user_profiles/eligibility_lists`), `policy` is a required string query parameter. It carries the policy attestation key, the identifier that names the eligibility list, such as `efs_edc_20261119`.

When the value doesn't name any list, the endpoint returns no versions, so a typo in the key shows up as an empty result. Compare the key you sent character by character with the one you meant to use. The endpoint is also limited to platforms that Anthropic has approved for it.